**Using skills already in a Bedrock session's sandbox**

If the skills for a Claude Managed Agents agent on Amazon Bedrock sit in a sandbox folder, give the agent that folder's absolute path. It may be 1024 printable ASCII characters at most, without template variables or ".." segments. Sessions write to `/mnt/memory`, so neither that folder nor anything beneath it qualifies. The `read` tool must be enabled on the session's agent. In the beta Create Agent request, this is the `path` of a `skills` entry whose type is `sandbox_path`:

```json
{"skills": [{"type": "sandbox_path", "path": "/srv/agent-skills"}]}
```